A front-end engineer at a real-estate firm has placed Zoom calls inside a listings dashboard so agents can walk buyers through properties. She would like to grey out the camera, microphone or share-screen control when the visitor's browser cannot handle it, rather than let an agent click and fail. Her app uses the Zoom Meeting SDK for Web in Component View.

For Component View, the browser-support reference in the Zoom plugin for Claude calls `checkSystemRequirements()` on the `client` object and reads three separate fields, one each for video, audio and screen share:

```javascript
// Component View
const requirements = client.checkSystemRequirements();
console.log('Video supported:', requirements.video);
console.log('Audio supported:', requirements.audio);
console.log('Screen share supported:', requirements.screen);
```

Because each capability has its own field, she can decide control by control. Client View apps use `ZoomMtg.checkSystemRequirements()` and `requirements.browserInfo` instead.